**My loop processes PDFs with Haiku one after another. What's a simple way to run those calls at the same time in Python?**

Use a thread pool. The Claude Cookbook recipe "Using Haiku as a sub-agent" (March 13, 2024) runs its Claude Haiku 5.5 extraction calls concurrently with `ThreadPoolExecutor`:

```python
from concurrent.futures import ThreadPoolExecutor

def process_pdf(pdf_path):
    return extract_info(pdf_path, haiku_prompt)

with ThreadPoolExecutor() as executor:
    extracted_info_list = list(executor.map(process_pdf, pdf_paths))
```

`extract_info` is the recipe's function that sends one PDF's page images and a prompt to Haiku 5.5, and `pdf_paths` lists the downloaded files. The wrapper `process_pdf` takes only a path and always supplies `haiku_prompt`, so every PDF is processed with the same prompt.